A turned-off MCP connector treats new and existing Claude Managed Agents (beta) sessions differently. The connector joins agents to Model Context Protocol (MCP) servers, and an organization admin can disable it in the Claude Console, a setting that Amazon Bedrock lacks. While it is off, creating a session fails if the agent has MCP servers. A session created earlier continues, minus its MCP tools, and at the start of each turn it emits one `mcp_connection_failed_error` per MCP server.